A design lead at a pump manufacturer has three impeller options, a spreadsheet of weighted criteria and a folder of simulation results. Her review is coming up, and she needs one document that ranks the options and shows where each number came from.

The `trade-study-report` skill is built for that job. It belongs to the Claude for Manufacturing plugin, published in the anthropics/claude-plugins-official GitHub repository as a reference implementation that is not actively maintained. The skill takes a filled-in trade study matrix (criteria, weights, options and scores) along with its analysis results and produces two things: a scored comparison and a decision memo. Every score is cited to its source, so a reviewer who questions a figure can trace it to the report behind it. She supplies the matrix and the results, then asks Claude to write the trade study.